**Review comment on an upgrade ticket: "Move our service to Anthropic Go SDK version 2"**

A developer drafted a ticket for upgrading a Go service that depends on `anthropic-sdk-go`, Anthropic's SDK for the Go language. The draft read:

> Target: version 2 of the SDK.
> Procedure: work through the steps in the migration document in the `anthropics/anthropic-sdk-go` repository.

The reviewer accepted the first line and asked for a change to the second:

> The target is fine, since the Go SDK does have a version 2. The procedure names the wrong place, though. That repository document has no steps to work through. All it does is refer you onward: it says that anyone upgrading to version 2 should follow the migration guide, and that the guide is in the Claude API docs. Whoever picks up this ticket would open the repository, read one sentence, and then have to go to the docs anyway. Please cite the guide itself.

The developer revised the ticket:

> Target: version 2 of the SDK.
> Procedure: follow the version 2 migration guide in the Claude API docs.
> Note: the migration document in the repository only points to that guide.

With that wording, the reviewer approved the ticket.